**What exactly is a "finding"?**

*First week with self-hosted Claude Managed Agents. Risk detection shows findings. Is that just a score, or does it tell me what to do?*

A finding describes one risky act within a session. It contains excerpts from the transcript and names a type of risk, for example **Followed a prompt injection**.

Most findings, though not all, add a recommended fix with a link to the page where you make the change. Some examples, by location:

- **Agent:** turn off tools that the agent doesn't need, or change a tool's permission.
- **Vault:** move a secret into a vault, or replace it.
- **Memory store:** edit a memory, or remove it.

Read the excerpts to see what happened, then follow the link.